A newly hired assistant professor, Henrik, has five possible directions for his lab and room for perhaps two. He would like a structured way to choose, one that rests on a published method rather than on instinct.

The Scientific Problem Selection skill addresses this. It is offered in the Life Sciences Marketplace for Claude Code, in the GitHub repository anthropics/life-sciences, where a skill is a domain-specific workflow that extends Claude's expertise. This one is a systematic framework for scientific problem selection and strategic research decisions, and it is based on Fischbach & Walsh's methodology from Cell (2024). That gives Henrik a named method behind the process.

The plugin ID is `scientific-problem-selection@life-sciences`, and he sets it up in Claude Code with two commands:

```bash
/plugin marketplace add anthropics/life-sciences
/plugin install scientific-problem-selection@life-sciences
```